The 2026 State of AI Agents Report stated Anthropic's view that the question facing leaders in 2026 was not whether to adopt AI agents but how to scale them strategically. It tied that task to three issues measured in the late-2025 survey run with the research firm Material: integration challenges (46%), data quality requirements (42%) and change management needs (39%).